Depth, concurrency and spend are the three things a harness built on Claude Code or the Claude Agent SDK can cap deterministically when Claude Opus 5 launches subagents, the helper agents it delegates to. A version check comes first: the caps are missing from older Claude Code releases, so both Claude Code and a pinned SDK need updating ahead of the switch to Claude Opus 5. Spend is limited with the SDK option `max_budget_usd` (TypeScript: `maxBudgetUsd`). The other two use environment variables, `CLAUDE_CODE_MAX_CONCURRENT_SUBAGENTS` for concurrency and `CLAUDE_CODE_MAX_SUBAGENT_SPAWN_DEPTH` for depth.